Platform availability for progress updates, the short notes that Claude writes between tool calls, is beta everywhere the feature is offered. That covers the Claude API, Amazon Bedrock, Amazon Bedrock (bedrock-runtime), Claude Platform on AWS, Claude Models on Google Cloud (Anthropic managed), Claude Models on Google Cloud (Google managed) and Microsoft Foundry. Each request needs the `thinking-display-updates-2026-08-18` beta. Amazon Bedrock (bedrock-runtime) takes it in the `anthropic_beta` array of the request body.